Tomasz, a platform engineer at a Claude Enterprise customer, is writing a cleanup job. His draft has two steps: wipe a team's Claude Code configuration, then take that team out of the organization's group ordering. He wonders whether the second step is needed.

It isn't. In the beta Claude Code Managed Settings API, which only Claude Enterprise organizations can use, the Delete RBAC Group Claude Code Managed Settings endpoint handles both in one call. Sending `DELETE /v1/organizations/claude_code/managed_settings/rbac_groups/{rbac_group_id}` deletes the RBAC Group's Claude Code managed settings and also removes that group from `rbac_group_order`. Tomasz can drop his extra step. The single request needs an organization-level Admin API key with the `write:claude_code_managed_settings` scope and the header `anthropic-beta: ce-claude-code-managed-settings-2026-10-06`.